`tunnel.connectTokenSecret` is a Helm value in a Claude Enterprise MCP tunnel install that names a Kubernetes Secret. That Secret must contain a key called `connect-token`. Verify both the name and the key when a rollout doesn't finish and a new pod reports `CreateContainerConfigError`, and do it promptly, since the old pods serve only until they restart.